**WebSearch session limit**

The WebSearch session limit caps an interactive Claude Code terminal session at 200 WebSearch calls. One count covers the whole session. Searches made in the main conversation draw from it, and so do searches made by subagents, the agents Claude spawns with their own context window to handle a task. A parallel research fan-out, for example, counts against the same 200.